Fatima's agent does a simple, repetitive chore many times a day. She never chose a model for it, and now she wants quicker runs and a smaller bill.

When nothing selects a model, a new Claude Agent SDK session begins on Claude Code's default model. Three things can override that: the `model` option, her settings, or her environment. Setting `model` in the options passed to `query()` lets her pin a specific model, or choose a smaller one so that the agent is faster and cheaper.

```typescript
const options = {
  model: "claude-sonnet-5",
};
```

Python uses the same field name, as in `ClaudeAgentOptions(model="claude-sonnet-5")`. The value can be a full model name or a model alias, which is a name that resolves to a particular version.